The Batch API halves the token prices of Claude Fable 5.2. At base rates, the model charges $8 for each million input tokens and $40 for each million output tokens. Because the 50% Batch API discount covers input and output alike, batched requests to Claude Fable 5.2 work out to $4 per million input tokens and $20 per million output tokens.